"Most features work" is not the same as "all features work" when Claude requests run asynchronously in bulk. A request with images, tool definitions or caching is fine. One that carries `max_tokens: 0`, `fallbacks`, `speed` or `stream` is not allowed, and neither is one that relies on async tools (the wait tool, or `status` on a `tool_result`). Those settings have to come out before the request goes to the Message Batches API.